A sample token, requested from the Azure platform's local endpoint and decoded, confirms the claims that an Anthropic federation rule must match for Claude API access. A v2.0 Microsoft Entra token for a managed identity has this payload, with identical `sub` and `oid`:

```json
{
  "iss": "https://login.microsoftonline.com/<TENANT_ID>/v2.0",
  "sub": "9f8e7d6c-1a2b-3c4d-5e6f-...",
  "aud": "<APP_ID>",
  "oid": "9f8e7d6c-1a2b-3c4d-5e6f-...",
  "tid": "<TENANT_ID>",
  "azp": "<IDENTITY_CLIENT_ID>",
  "ver": "2.0",
  "exp": 1775527120
}
```

If `ver` is `1.0`, the claim names and values differ.